`"tools"` with two short entries is the whole configuration for web access in a Claude API request: `web_search_20260318` for searching and `web_fetch_20260318` for retrieving page content.

```json
{
  "tools": [
    { "type": "web_search_20260318", "name": "web_search" },
    { "type": "web_fetch_20260318", "name": "web_fetch" }
  ]
}
```

On Claude 4.6 and later models, these versions also perform dynamic filtering, meaning that Claude writes and executes code to filter search results before they reach the context window. It activates automatically, and the request carries no beta header for it.